An API key with no workspace scope can be pointed at a particular workspace in the Anthropic Terraform provider (`anthropics/anthropic`, beta), starting with version 0.2.0, provided that it is not an Admin API key. Apart from that case, a provider block on the Claude API whose credential is organization-level has to leave the workspace setting out. The argument that such blocks omit, and that the unscoped key uses to find its workspace, is `workspace_id`.